Elif, a consultant on a Max plan, shares Claude Code session links with two collaborators on a private GitHub repository. She assumed GitHub's permissions would carry over, until an acquaintance with no access to the repository opened one of the links.

On Max, Ultra and Pro plans, the **Require repository access to view your shared sessions** toggle is off by default. Turning it on limits the cloud sessions she shares to recipients with access to each session's private repositories. She finds it on claude.ai under **Settings > Privacy** by clicking **Manage** next to **Shared Code sessions**.

The toggle's limit applies to cloud sessions. People without repository access may still be able to open a Remote Control session's link, so Elif shouldn't rely on the setting for those sessions.